**Q: Fuel iX is an Anthropic product that TELUS licenses, isn't it?**

No, Fuel iX belongs to TELUS. It is a proprietary generative AI platform that TELUS built itself, rather than simply adopting publicly available AI tools when generative AI first came to market. Anthropic's customer story calls it the backbone of the company's AI transformation.

The Anthropic connection comes through the models. Fuel iX was designed with a "choice-first" philosophy, meaning that it gives TELUS team members a secure and flexible environment in which they can pick among AI models for different tasks. Claude models, developed by Anthropic, are among those options, so Claude is one of multiple models available on a platform that TELUS developed.